**Firewall ticket for a Claude Platform MCP tunnel: requests come from Anthropic, so I should file an ingress rule, yes?**

File an egress rule only. MCP tunnels (research preview) involve two directions that point opposite ways.

The connection starts on your side. cloudflared, the tunnel connector in your network, dials outbound to the tunnel edge, Cloudflare's edge servers. Your firewall sees only egress on port 7844, and no inbound port is opened.

The requests go the other way. Once the connection is established, MCP requests travel over it from Anthropic toward your network, through cloudflared to the proxy and on to your MCP server.

The label "outbound-only" applies to the connection, not to the requests it carries.